A bookkeeper, Omar, has just taken over the books of a small brewery. He does not yet know which account or tax code the company uses for packaging, and the owner has asked him for an adjusted report by Friday.

The brewery keeps its accounting in Light, a finance platform for spend, bills, cards and accounting. Through the Light connector in the Claude marketplace, Omar can ask Claude to search the chart of accounts, which is the company's list of ledger accounts, and to search tax codes in Light. The connector's tools include `search_accounts`. For the owner's request, he can ask Claude to run and edit financial reports, which the listing says are scoped to the user's company. He needs the connector connected first, and Claude acts within his account and permissions.